**Claude API says `not_found_error`. What exactly isn't found?**

The resource your request asked for. This error type goes with HTTP 404, and the two things to inspect are both in the request URL: the endpoint path, and any resource IDs included in it. Print the final URL your code sends and compare each piece with what you intended.

The response body looks like this:

```json
{
  "type": "error",
  "error": {
    "type": "not_found_error",
    "message": "The requested resource could not be found."
  },
  "request_id": "req_011CSHoEeqs5C35K2UUqR7Fy"
}
```

A message like that one doesn't say which part is wrong, so check the path and the IDs separately. The `request_id` field is there to make tracking and debugging the call easier.